Asking in the prompt is how a developer gets a tool call from Claude Opus 5.6, since no request setting can compel one. Code from Claude Opus 5, 4.8, 4.7, 4.6, 4.5, 4.1 or Claude Sonnet 5 that forced a call should move that instruction into the prompt, or the Messages API can answer with a 400 error. Only `auto` (the default) and `none` are valid types for the setting involved, `tool_choice`, spelled `toolChoice` in Java and PHP and `ToolChoice` in C# and Go.